The session endpoints of the Claude Compliance API return two 404s that concern availability, not deletion. For local sessions, which run on users' machines, every call (the list included) answers `Local sessions are not available.` while those endpoints are unavailable to the parent organization. The session ID plays no part, and the condition can be temporary, so keep queued IDs. For remote sessions, which run in the cloud, a `pending` session is still being provisioned and has no transcript, and its messages endpoint returns 404 until the session starts.